**Q: New user here. After an investigation I got "The Quality Register was not updated" and a reason. Why would Claude for Manufacturing say that?**

The root-cause-capa skill lets Claude report the register as updated only when the publish returned a URL in that same run. Otherwise Claude is told to offer the page in the conversation with the line "The Quality Register was not updated: [reason]." It is also told never to call the page "shared."

The page, titled "<Site>: Quality Register", lists open corrective actions and carries each NCR (nonconformance report) and 8D corrective action report by reference. It closes the plugin's Chain 2. It is also one of two pages that Chain 5 produces from one run; the other is the Supply Chain page, which belongs to the `supplier-quote-request` skill.